Lena inherits three Python scripts at a regional newspaper. One summarizes council minutes with Claude Sonnet 4, another drafts headlines with Claude Opus 4, and the third checks captions with Claude Opus 4.1. She has a week for cleanup and wonders which model choices are outdated.

All three models were marked as deprecated in the Anthropic Python SDK, in two separate releases. Version 0.95.0, released on 2026-04-14, marked Claude Sonnet 4 and Claude Opus 4 as deprecated. Version 0.106.0, released on 2026-06-05, did the same for Claude Opus 4.1.

An SDK older than 0.95.0 predates both markings, and a version from 0.95.0 through 0.105.0 predates the one for Claude Opus 4.1. Lena therefore cannot rely on an old installed copy to tell her this. She lists all three scripts for a model change.